The v1 migration guide for the Anthropic Python SDK covers existing code from the `httpx` era. It is kept in the `anthropics/anthropic-sdk-python` repository on GitHub. Such code needs attention because `anthropic`, the Python package for the Claude API, has been built on `httpx2` since 1.0, and objects from `httpx` are rejected or fail at request time. The `/claude-api upgrade python` command covers the same `httpx`-era code.